**I maintain scripts that store Claude Security project and finding IDs from the API. Do those identifiers stay the same after a project moves to the latest version?**

No. Projects and findings that moved to the latest version of Claude Security have new IDs in the API. The findings themselves were copied with their status, but they are identified differently now, as are the projects that hold them. IDs your scripts saved from the earlier version won't match the moved items, so refresh them with the new values. Anthropic stated this in the Claude changelog entry of November 23, 2026, which announced the earlier version's retirement.